"We already have a key that works in several regions, so can we reuse it?" asks an engineer on an airline crew-scheduling tool. The tool runs on Claude Platform on AWS, and the team wants its workspace encrypted under a key it owns.

Customer-managed encryption keys (CMEK) cover that goal, but Anthropic rejects multi-Region keys, so the existing key is out. The engineer creates a new AWS KMS key, in the AWS account hosting the Claude organization and in the workspace's region, and checks four settings on the **Configure key** step:

- **Key type:** Symmetric
- **Key usage:** Encrypt and decrypt
- **Key material origin:** KMS
- **Regionality:** Single-Region key

The last two settings sit under **Advanced options**, so the engineer looks there before clicking **Next**.